**Will the Modal bearer token break my local Docker setup?**

All three tiers of the Claude Cookbook recipe "Hosting your agent" share one `server.py`. If it checks a token on Modal, do my Docker and Kubernetes deployments start rejecting requests too?

**Answer:** They don't. `server.py`, the HTTP server that wraps the Claude Agent SDK agent, checks the bearer token only when the `AGENT_AUTH_TOKEN` environment variable is present. The Modal deploy script sets that variable because the Modal tier exposes a public URL with no gateway in front of it. The Docker and Kubernetes tiers are unaffected, since without the variable the server does no token check of its own. Those two tiers assume an authenticating gateway handles callers, so an unset variable means authentication has to happen in front of the server.